**Q: I've heard the valuation football field is one of the charts you can't skip in Anthropic's initiating-coverage skill. Is that right?**

Yes, it is mandatory. The initiating-coverage skill belongs to the equity-research plugin in Anthropic's financial-services GitHub repository, and its Task 4 (Chart Generation) marks the Valuation Football Field as one of four mandatory charts. The other three are revenue by product, revenue by geography and the DCF (discounted cash flow) sensitivity heatmap. A football field compares valuation methods by drawing each one's price-per-share range as a horizontal bar. In this skill the chart carries the title "Figure 32 - Valuation Football Field", and the image is saved under the file name `chart_32_valuation_football_field.png`.